**Q: Are the bullet items under each MCP roadmap area the only work allowed there? And who would I even talk to about helping?**

The bullets don't mark the limit of an area. In the Model Context Protocol (MCP) roadmap, the items listed under a priority area are the deliverables prioritized for that roadmap period. The rest of the area is open scope, and Working Groups are expected to define and contribute further work within it. For a contact, each priority area names the Core Maintainers responsible for it, and anyone interested in contributing can reach them on Discord. In the roadmap updated 2026-11-16, for instance, Kurtis Van Gent and Nick Cooper are named for HTTP-Native Transport Unification and Hardening.